**Exercise: which of these browser use calls should be refused?**

In the Claude API's browser use tool (`browser_toolset_20260801`), member tools name their destination in one of three ways. A `CoordinateTarget` is a coordinate, a `RefTarget` is an element reference such as `ref_2`, and a `Target` may be either one. Validation is the job of your executor, the application code that runs each call, since the API does not enforce input bounds. Judge each call below before reading its answer.

**A. `hover` aimed at the reference of a menu heading.**
Accept. `hover` takes a `Target`, so it can rest the pointer on an element or a coordinate, and it never clicks.

**B. `mouse_move` aimed at that same reference.**
Refuse. `mouse_move` accepts a `CoordinateTarget` only.

**C. `left_click_drag` with a reference in `from` and a coordinate in `target`.**
Refuse. Both ends must be coordinates. The member presses at `from`, drags to `target` and lets go.

**D. `left_mouse_down` at one coordinate, followed by `left_mouse_up` at another.**
Accept, provided both points fall within your viewport. The first call presses and holds the left button and the second releases it, forming a custom drag.

**E. `file_upload` aimed at the coordinate of a file field, with `paths` filled in.**
Refuse. This member needs a `RefTarget` for the file-input element.

**F. `file_upload` with a valid reference and only `document_ids`.**
Accept if you enabled the member. Staged `document_ids`, `paths` on the executor's filesystem, or the two together all satisfy the rule that at least one is present. The member is disabled by default, and a call that names a disabled member still has to be answered with an error result.